**`evaluate_end_to_end` versus `evaluate_retrieval`: running time**

`evaluate_end_to_end`, the Python function that scores final answers in the Claude Cookbook guide to retrieval augmented generation (July 2, 2024), was far slower than `evaluate_retrieval` in the recorded Level 2 run. Retrieval evaluation finished 100 questions in about 6 seconds, around 16 items per second. End-to-end evaluation, with Claude 3 Haiku generating and Claude 3.5 Sonnet judging, needed roughly 4.5 to 5.5 seconds per question, an estimated 7 to 9 minutes overall. A full run may also hit rate limits depending on usage tier.

```python
avg_precision, avg_recall, avg_mrr, f1, precisions, recalls, mrrs = evaluate_retrieval(
    retrieve_level_two, eval_data, level_two_db
)
e2e_accuracy, e2e_results = evaluate_end_to_end(answer_query_level_two, level_two_db, eval_data)
```